"Who holds the key and bucket?" is one of two questions that set a company's path for offering Enterprise Frontier Safeguards (EFS) to its Claude customers, a beta feature. The bucket stores safety data, including encrypted copies of prompts and responses, and either the company or the customer can be the holder. The answer has two further effects. It sets whom a failure of the key or the bucket affects, and it sets whether a customer might see parts of the company's prompts.